Uploading a plugin marketplace `.zip` for a claude.ai synchronization check uses a form upload. Validate Plugin Marketplace Archive, a Plugins API endpoint limited to Claude Enterprise organizations without HIPAA readiness enabled (Claude Platform, or Claude Console, is excluded), takes these curl options:

```bash
-H 'Content-Type: multipart/form-data' \
-F 'archive=@/path/to/archive'
```

Exactly one file part is allowed, sent with a filename; extra fields or a duplicate part cause a 400, and anything over 32 MB causes a 413. That single field in the `multipart/form-data` body is named `archive`.